**How to continue a paused turn in the beta Claude Messages API**

A long-running turn on `POST /v1/messages` can come back with `stop_reason: "pause_turn"`. The API has paused the turn, and sending the response back as-is in a further request lets it carry on. The response's `stop_details` object, which gives structured information about the stop, explains what that request needs.

1. Confirm that `stop_details.type` is `pause_turn`, meaning the server paused the turn.
2. Read `stop_details.resumption`. A `type` of `available` comes with a `token`, and a `type` of `unavailable` means this stop has none. The `max_tokens` and `server_timeout` stop details carry the same `resumption` field.
3. Append the response's content to the end of `messages` as an `assistant` message.
4. Either send the token or disable `resumption`. The follow-up request has to do one of the two.

This Python function builds the follow-up body when a token exists. Both arguments are parsed JSON: the earlier request body and its response.

```python
def continue_body(request, response):
    resumption = response["stop_details"]["resumption"]
    if resumption["type"] != "available":
        raise ValueError("this stop has no token")
    body = dict(request)
    body["messages"] = request["messages"] + [
        {"role": "assistant", "content": response["content"]}
    ]
    body["resumption"] = {"type": "enabled", "token": resumption["token"]}
    return body
```

The token is opaque. Save it and return it exactly as received, no later than 24 hours afterward. Leave room when storing it, because it can be far larger than everything else in the response, and avoid code that depends on its size or encoding, since both can change.